Saga — Project Tracker for AI Agents keeps its data in SQLite. Each project gets its own self-contained database file, and that file is named `.tracker.db`. The plugin's listing in the Claude marketplace describes this storage arrangement as needing "zero setup." Having one file for each project matches Saga's description as a tracker that is scoped per project.